**Q: I like being able to work past my Claude plan's limits, but I'm nervous about runaway costs. What controls do I get?**

Usage credits, the pay-as-you-go option on Claude Pro, Max, and Ultra, come with three spending controls:

- **Monthly spending cap:** the maximum amount you're willing to spend on usage credits each month.
- **Auto-reload:** automatically purchases additional credits when your balance drops below a threshold you set. It is only available on the web.
- **Usage alerts:** notifications that tell you when you're approaching your usage credit limits.

Usage on credits continues until you hit the monthly cap, or until your balance runs out with auto-reload off. Leaving auto-reload off therefore means usage on credits ends when your purchased balance is spent.